**Parsing load-test output in a script**

A build engineer named Tomasz hammers his company's inventory MCP server every night and feeds the numbers to a dashboard script. After he added one flag, the script stopped finding `errorRate` at the top level.

The MCP Inspector prints its load-test summary as JSON in two shapes. With `--format json`, the summary is wrapped in `{ "result": … }`, so every field sits one level down. With no `--format` and stdout going to a pipe or a file, the bare summary is printed as pretty-printed JSON. That bare shape exists so that scripts written against earlier releases keep working. To be explicit, Tomasz passes `--format json` and reads the fields from `result`.

```bash
mcp-inspector --cli <server> --method tools/call --tool-name search \
  --tool-arg query=mcp --load --format json > summary.json
```